**Questions and answers about the Gainsight (Staircase AI) plugin for Claude**

**Which tools does the Gainsight (Staircase AI) plugin list?**
Its Claude marketplace listing names two. The first is `staircase_query`, and the second is `staircase_fetch_evidence`.

**Where does the plugin's information come from?**
It comes from Gainsight's Staircase AI. The plugin's job is to bring customer intelligence from Staircase AI into Claude, and the listing describes that intelligence as live.

**What counts as customer intelligence here?**
Customer sentiment, risk, engagement and insights are the four kinds that the listing names. It introduces them with the word "including."

**Why would someone bring that information into Claude?**
The listing's answer is grounding. Its stated aim is that every answer, every insight and every recommendation rests on real customer context. This is the goal as the listing describes it.

**Where is the plugin found, and how is it presented?**
Gainsight (Staircase AI) appears among the plugins in the Claude marketplace on claude.com. Under the plugin's name sits the tagline "Power AI Workflows with Customer Context," followed by an "Add to Claude" link that opens in a new tab.

**How does the tagline relate to the description?**
Both use the phrase "customer context." The tagline ties it to AI workflows, and the description ties it to the answers, insights and recommendations that the plugin aims to ground.